Lift passes on a ski resort's site are sold through a calendar widget that another company's domain serves inside the page. A trip-planning agent on `claude-sonnet-5-5` reads the page and finds no dates to select.

Elements inside cross-origin iframes often lack a useful accessibility node. The same goes for canvas-rendered interfaces, embedded video or remote-desktop surfaces, and heavily virtualized lists. The browser use tool (`browser_toolset_20260801`) covers such content visually: Claude calls `screenshot`, uses `zoom` for a closer look, and then clicks with a coordinate target in viewport pixels.

```json
{
  "type": "tool_use",
  "id": "toolu_01Ez4kLb1nQ2vXo8sJ9pWm3c",
  "name": "left_click",
  "toolset_name": "browser",
  "input": { "target": { "type": "coordinate", "x": 705, "y": 388 } }
}
```

One job falls to the application's executor: it has to determine which frame the point lands in, here the widget's iframe, and deliver the click there.